A developer supporting the accounting team wants to know which call actually creates the wallets in Tres Finance and where rejected ones are reported.

In the tres-wallets-upload skill of the TRES Finance plugin for Claude Code, on-chain wallets are created through the TRES MCP with the GraphQL mutation `updateBatchInternalAccounts`, which takes a list of `InternalAccountInput` objects:

```graphql
mutation UpdateBatchInternalAccounts($internalAccounts: [InternalAccountInput]) {
  updateBatchInternalAccounts(internalAccounts: $internalAccounts) {
    internalAccounts {
      id
      name
      identifier
      parentPlatform
      status
    }
    validationResults {
      iaIdentifier
      validationResult {
        issueType
        errorMessage
      }
    }
  }
}
```

The response has two parts. `internalAccounts` returns each wallet's id, name, identifier, parentPlatform and status. `validationResults` pairs an `iaIdentifier` with a `validationResult` holding `issueType` and `errorMessage`, and that is where the developer looks for problems. The skill tells Claude to surface those two values to the user.